A postdoctoral fellow is finishing the methods section of a manuscript and needs to credit the software that produced his gene expression results. He ran the analysis with the nextflow-development skill from the bio-research plugin in Anthropic's knowledge-work-plugins repository. The skill's attribution note says that anyone publishing results should cite the appropriate pipeline, meaning the nf-core pipeline that was actually used.

The citations are available in each nf-core repository's CITATIONS.md file. Since he used rnaseq at version 3.22.2, the example that the skill gives is the one he needs: https://github.com/nf-core/rnaseq/blob/3.22.2/CITATIONS.md. A colleague who ran sarek for variant calling or atacseq for chromatin accessibility would look in the CITATIONS.md file of that pipeline's own nf-core repository and take the citations from there.